# Troubleshooting Auto mode after Claude Code's built-in safety check ends

These entries apply to Claude Desktop deployments on an LLM gateway after February 16, 2027. From that date, Auto mode, the mode in which a safety check reviews Claude's actions, relies on the model provider behind the gateway. The provider's decision on an action is a *verdict*.

## Turns fail with `Auto mode needs a newer version of Claude Code`

**Cause:** Claude Desktop versions earlier than 19.9903.1 can fail Auto mode turns with an error like this once the built-in check is gone.

**Fix:** Bring every device to Claude Desktop 19.9903.1 or later. An organization that installs Claude Code on its SSH hosts itself updates the hosts first.

## Actions wait for approval or don't run

**Cause:** The action needed a review and received none. With the built-in check ended, such an action is held for a user's approval or isn't run. Sessions that do receive verdicts behave as they did before.

**Fix:** Confirm that the gateway passes the provider's review through, and that the provider runs the review for the selected model.

## The gateway or the provider can't return verdicts

**Fix:** Turn off **Allow Auto mode** (`autoModeEnabled`), which takes Auto mode out of both tabs. This is meant to be done by the time the built-in check ends.

## Claude tab turns still fail in Manual mode after Auto mode is removed

**Fix:** Also turn off **Server-side Auto mode checks**.

## A settings change seems to do nothing

**Cause:** Changes to either setting take effect for a user only after that user quits Claude Desktop and opens it again.